The review screen that a frontend developer built for her coding agent sometimes shows a blank before-and-after panel after a file is saved. She suspects her renderer is broken.

The blank panel can be expected behavior of the `Write` tool in the Claude Agent SDK for Python. Its output has `structuredPatch`, a list of diff hunks (blocks of changed lines), each with `oldStart`, `oldLines`, `newStart`, `newLines` and `lines`. The list is empty in three cases: the file is new, nothing changed, or Claude Code skipped the diff. An empty list therefore doesn't prove that the file stayed the same.

`originalFile` holds the previous content, but it is `None` for a new file or when the previous content was too large to include, so it isn't a guaranteed fallback.

```python
def diff_lines(output: dict) -> list[str]:
    return [line for hunk in output["structuredPatch"] for line in hunk["lines"]]
```